The approval ask in Step 11 of the Claude for Manufacturing `onboarding` skill comes after Claude has shown the full draft of the plant's profile, and it offers two answers. Replying "yes" writes the files plus both private pages, so every new task finds them. Replying "yes, folder only" is the alternative. The files in question are the profile and the rates file, which hold the plant's configuration and its commercial rate values respectively.